**Who retires an old MCP tunnel connect token, and where**

When every install of a Claude Enterprise MCP tunnel has switched to a new connect token, the old one needs to be retired, and that task goes to an Owner or Primary Owner. Ask that person to open **Organization settings > Tunnels** in claude.ai and go to the page for the tunnel. There, the partial **Token** value shows which entry is the old token. The Owner opens that entry's three-dot menu and chooses **Revoke**.